Objects can linger in an Amazon S3 bucket used as customer-owned storage for Enterprise Frontier Safeguards (EFS, in beta), since the setup files' lifecycle rules don't cover them. Encrypted objects that Anthropic no longer tracks, left by an interrupted or repeated write and possibly kept through the monthly cleanup, sit under `media/`. Objects that outlasted the limited number of days during which Anthropic reviews a day's objects for deletion sit under `slab/`. The steadily growing set that Anthropic's software never deletes is under `slab-manifest/`.